# Message glossary: four upgrade errors in self-hosted Claude Managed Agents

Each entry gives the wording that appears during an upgrade, its meaning and the response.

**`servers of another release are still running`**
The database migration, which changes the schema before the new servers start, was refused, and the database is unchanged. Go back to the "Stop running work" step of the upgrade and make sure that every server stops. A server that exited uncleanly still counts as running for 20 seconds, so let that time pass before the next try.

**`'server' has invalid keys: {setting}`**
The release that you are starting has no setting with the name shown. Remove the setting and repeat the command that failed. Kubernetes deployments keep these settings under `server.config` in the server values file.

**A Helm conflict on `.spec.replicas`** (Kubernetes)
The replica count was last changed by something other than Helm. Provided that no other field is in conflict, repeat the same Helm command with `--force-conflicts` added.

**`required variable CMA_PG_USER is missing a value`** (Docker Compose)
The `.env` file lacks the database and volume names that the `keep-names.sh` script records, and Compose stops without them. The fix is to run the script again. Typing in the variable during an upgrade is hazardous: with only `CMA_PG_USER` set, or with a wrong volume name, the stack comes up on an empty database. Names are added by hand only when the script's own error asks for them, and they go in the old `.env`.